Ceviche MCP is turned on per team. The plugin, listed in the Claude marketplace, gives Claude read-only access to a team's books in Ceviche, the finance operations platform for venture funds and fund administrators. A team that wants it turned on contacts Ceviche at operations@ceviche.ai.